Correct streaming code can still look as if it does not stream. With the Anthropic PHP SDK, a `foreach` loop over a Claude API stream gets all of its events together at the end of the response if the PSR-18 client (the installed HTTP client following that PHP standard) buffers. Incremental events need a client that returns the body piece by piece. The SDK sets this up by itself when the client it discovers is Guzzle.